Most messages to Hana's travel-booking assistant are simple date changes, but a few involve rerouting a whole itinerary. Everything runs at one thorough setting, so the simple requests feel slow.

On the Claude API, she can run routine turns at low effort, which trades some capability for fewer tokens and calls, and raise effort only for turns that need it. With a Claude 5.5 model on adaptive thinking and the `mid-conversation-output-config-2026-07-01` beta, she appends `{"role": "system", "content": [], "output_config": {"effort": "high"}}` before a hard turn, which keeps the prompt cache. It won't work with Haiku 5.5's thinking off or Sonnet 5.5's `between_tools`.

In production, something has to pick the hard turns. Hana could decide by task type or with a classifier. How much time she saves depends on her mix of easy and hard turns, so she should measure it on her own conversations.